**Setting the Vertex AI project and region in Claude Desktop on 3P**

*We run Claude models on Google's Vertex AI. Which config keys pick the project and the region?*

Use `inferenceVertexProjectId` and `inferenceVertexRegion`. Both are string keys in the managed configuration of Claude Desktop on 3P, available since version 1.2581.0.

The first, labeled "GCP project ID" in the app, holds the Google Cloud project ID for Vertex AI inference. The second, "GCP region," holds the GCP region where your Vertex AI Claude models are deployed.

Of the two, `inferenceVertexProjectId` is consent-required: a project ID delivered by a bootstrap server applies only after the user approves it, unless machine-scoped device management set that server's address. The `trustBootstrapDelivery` key overrides that default.